**Q: I've used Close CRM for years and remember seeing that Claude's connector has tools for finding workflows and scheduling links, as well as templates. Am I remembering that right, and what else is in that group?**

You are. The Close MCP server, which links Close to Claude through the Model Context Protocol (MCP), lists `find_workflows` and `find_scheduling_links` on its Claude marketplace page. The template tools are `find_email_templates` and `find_sms_templates`. Four more complete the group of eight `find_` tools: `find_lead_smart_views`, `find_lead_statuses`, `find_opportunities` and `find_pipelines_and_opportunity_statuses`. Note the plural "pipelines" in that last name, which differs from the separately listed `fetch_pipeline_and_opportunity_statuses`.